Referrals for zero data retention (ZDR) on Claude Platform should go only to end customers (a vendor's customers) who need ZDR and are likely to qualify with Anthropic. The application is for a customer that meets every one of three conditions: it is an established company that Anthropic can verify from public records, it has a direct agreement with the vendor, and it uses the vendor's product for its own internal business use. Companies that buy API access from the vendor, which have a `passthrough` user profile, can't get ZDR this way.